Detecting a broken Amazon S3 bucket under Enterprise Frontier Safeguards (EFS) customer-owned storage, a beta feature, takes direct observation. The status can stay unchanged when a daily check is inconclusive, and an email about the failure isn't something to wait on. Send requests and check whether fresh objects land under `slab/` or `safeguards-data/slab/`. Empty prefixes within a few hours of picking the destination for a workspace can instead mean the new setting might not be in effect.